Seven supporting tables are listed for extraction when Anthropic's initiating-coverage skill assembles a report: cash flow statement, balance sheet highlights, key metrics dashboard, margin bridge, working capital schedule, TAM sizing table and market share table. Alongside them, the skill wants Bull, Base and Bear cases set side by side as columns, with Revenue, EBITDA, margins and similar metrics as row headers, all read from Task 2's `Scenarios` tab. That last item is the Scenario Comparison Table in Task 5 of the skill, found in the anthropics/financial-services repository's equity-research plugin.